Devin, a motion designer, has added an assistant to his visual programming setup and sees several sets of instructions bundled with it. He wonders which one is supposed to come at the start of a job.

In the TouchDesigner plugin for Claude, the answer is the td-general skill. Its description reads: "Load FIRST on any TouchDesigner task, before any other td- skill." The rule covers every task, whether the work ahead is planning a build or designing a component.

The contents explain the position. td-general holds core TouchDesigner conventions and the skill map, and it covers workflow phases, naming, paths, tool preferences and universal pitfalls. These topics are general, while skills such as td-chop-family and td-dat-family each address one area. For Devin's next job, td-general is meant to load before either of those.